**Adding a slash command from a Claude Code mod**

To make a command such as `/gallery` available, a Claude Code mod registers it when the session starts. The event is `session.start`, and the call is `$.command.register`. The name is written as `gallery`, with no leading slash. In JavaScript:

```javascript
on('session.start', async ($, e, next) => {
  await $.command.register({ name: 'gallery', description: 'Open the sample pane' })
  return next(e)
})
```

The `on` function used here is the argument of `register(on)`, which the mod's entry module exports and uses to attach all of its event handlers.